The Zoom Cobrowse SDK API has 4 endpoint operations spread over 4 path templates, according to the Cobrowse SDK API reference in the partner-built Zoom plugin in Anthropic's knowledge-work-plugins repository. Every operation is a GET request, and all of them are grouped under a single tag, Sessions.

```
GET /cobrowsesdk/live_sessions
GET /cobrowsesdk/past_sessions
GET /cobrowsesdk/sessions/{sessionId}
GET /cobrowsesdk/sessions/{sessionId}/users
```